**Blocking reads or writes outside working directories over a managed `false`**

You can have Claude Code block access outside its working directories even if your organization's managed settings leave that block off. A `true` counts regardless of which scope it comes from, whether user, shared project or local settings. For writes, with Claude Code v2.1.314 or later, set `permissions.blockWritesOutsideWorkingDirectories` to `true`. For reads, with v2.1.257 or later, the key to set is `permissions.blockReadsOutsideWorkingDirectories`.